An analyst at a furniture retailer has 8,000 customer reviews to summarize. Her script calls Claude once per review in a loop, and she has to keep an eye on it until the last call returns. She doesn't need the summaries today.

The Message Batches API on the Claude Platform fits this job. Its Create a Message Batch endpoint, `POST /v1/messages/batches`, takes a batch of Message creation requests in one call, so that many Messages API requests are processed at once. She puts all 8,000 review prompts into a single request body and sends it. There is no separate start step, because a Message Batch begins processing immediately after it is created. She should plan around the timing, since a batch can take up to 24 hours to complete.